**A conversation about `read_only` memory stores**

Two engineers are looking at an agent that runs in a self-hosted sandbox for Claude Managed Agents (beta). The session attaches a memory store of style guides with `read_only` access.

**Priya:** The agent rewrote a style guide with a shell command. I thought that was impossible.

**Tomas:** It rewrote a copy. Anthropic hosts the store and its version history. Our worker, the process serving the session, keeps a working copy under `/mnt/memory/`. The `read_only` setting protects the hosted store from uploads. It doesn't freeze files on our disk.

**Priya:** So what is enforced?

**Tomas:** Three things. The worker's `write` and `edit` tools refuse to write under that store's directory. The worker uploads nothing from it. And the memory store endpoints reject a write made with the session's `secret`, the per-session credential that C# and Go spell `Secret`.

**Priya:** And `bash` slips past all three?

**Tomas:** For the local file, yes. Custom tools and MCP servers that we serve from the sandbox can too, since they have the worker's permissions.

**Priya:** Will the worker put the original back?

**Tomas:** Not by itself. Later tool calls read the altered text as long as this worker serves the session. The exception is when the store gets a new version of that file in the meantime. Then the next sync overwrites the local one.

**Priya:** When does the altered copy disappear?

**Tomas:** The worker deletes it on finishing with the session. If it exits without running teardown, the copy stays and we remove it.

**Priya:** How do we stop the edit next time?

**Tomas:** Turn off `bash` for that agent, and give it no custom tools or MCP servers that write to the sandbox's filesystem.